**`runStdio` in the mcp-builder complete example**

`runStdio` starts the example MCP server for local use in the mcp-builder skill's Node/TypeScript guide (anthropics/skills), which covers v1 of `@modelcontextprotocol/sdk` for projects already on v1. It checks for the API key, connects a `StdioServerTransport`, and reports status with `console.error`:

```typescript
async function runStdio() {
  if (!process.env.EXAMPLE_API_KEY) {
    console.error("ERROR: EXAMPLE_API_KEY environment variable is required");
    process.exit(1);
  }

  const transport = new StdioServerTransport();
  await server.connect(transport);
  console.error("MCP server running via stdio");
}
```

The HTTP startup function, `runHTTP`, begins with the same key check and exit.